The head of a three-person content team is taking stock of their recurring jobs: finishing podcast episodes, polishing tutorials, cutting short clips, making ads, repurposing blog posts, and repeating the same edit on whole folders. She wants to see whether one add-on for Claude covers that spread.

The Descript plugin's Claude marketplace listing names six items under "What's included". They are article-to-video for turning written pieces into short videos, batch-edit-recordings for one edit across many recordings, create-clips for captioned highlights from long recordings, create-social-ad for 15 to 60 second ads or promos, edit-podcast-recording for finished episodes, and edit-talking-head-video for vlogs, tutorials and course lessons. Her six jobs each have a match. Descript is a video and podcast editor directed from Claude, so her team describes the result they want there.